# Decision Guide: Controlling What Claude Can Reach in Claude Desktop

Two releases dated 2026-09-04, v1.46388.1 and v1.46388.3, changed what Code sessions and Cowork tasks can touch. Match the goal to the control.

**Keep Code sessions from reading outside their folders.** Use `blockReadsOutsideWorkingDirectories`, added in v1.46388.1 for third-party (3P) deployments. It limited reads to the session folder and the folders in `allowedWorkspaceFolders`. File tools refused reads anywhere else, and sandboxed shell commands lost access to the home directory, so consider whether those commands depend on files kept there.

**Make the permission policy always apply.** Use `disableBypassPermissionsMode`, also a 3P setting from v1.46388.1. It took bypass permissions mode away from both Code sessions and Cowork tasks, leaving Claude to follow the configured permission policy every time.

**Keep an MCP server from loading.** The answer depends on who added the server. On 3P deployments, v1.46388.1 changed Claude Code's `allowedMcpServers` so that it governed only servers users add themselves. That setting belongs in Claude Code's `managed-settings.json`; the managed-configuration schema is a different place. For a server defined in a `managed-mcp.json` file, use `deniedMcpServers`, because one that the allowlist formerly filtered out began to load.

**Give Cowork a broad location to work in.** Version 1.46388.3 added support for attaching the home folder, Windows Documents, AppData, the macOS Library folder, and whole drives. Some contents remained off-limits even then: Claude's own configuration and session data, and certain credential and shell-startup locations. Examples were SSH keys, AWS and Google Cloud credentials, and bash, zsh and PowerShell profile files.